**Q: Claude answered my question, but how do I know it used my new MCP server and didn't just answer from memory? Also, will I get a permission prompt?**

Look at the tool call in Claude's output. Claude Code labels it with the server's name, the one you chose when running `claude mcp add`. Seeing `claude-code-docs` on the call, for example, confirms the answer came from that Model Context Protocol (MCP) server and not from Claude's built-in knowledge.

As for the prompt, Claude Code may ask for permission the first time Claude calls the server. If it does, approve it. To be sure a test goes through the server, name the server in your prompt.